# Worked example: one bearer-token gateway, three places to use it

Priya's company runs an LLM gateway, a proxy between Claude Code and the model provider, at `https://llm-gateway.example.com`. It reads the `Authorization` header, which Claude Code fills from `ANTHROPIC_AUTH_TOKEN`.

**Editor.** For the Claude Code VS Code extension she runs **Preferences: Open User Settings (JSON)**, adds the setting below, and applies it with **Developer: Reload Window** from the Command Palette.

```json
{
  "claudeCode.environmentVariables": [
    { "name": "ANTHROPIC_BASE_URL", "value": "https://llm-gateway.example.com" },
    { "name": "ANTHROPIC_AUTH_TOKEN", "value": "sk-gateway-key" }
  ]
}
```

**Python agent.** Her Python Agent SDK script passes the same two variables. `ClaudeAgentOptions(env=...)` adds them on top of the inherited environment, so she copies nothing from the parent process, and gateway variables already set there would carry through too.

```python
options = ClaudeAgentOptions(
    env={
        "ANTHROPIC_BASE_URL": "https://llm-gateway.example.com",
        "ANTHROPIC_AUTH_TOKEN": os.environ["GATEWAY_KEY"],
    }
)
```

**CI.** Claude Code GitHub Actions needs a third variable. The token still travels from `ANTHROPIC_AUTH_TOKEN`, but the action checks for a credential before starting Claude Code, and `ANTHROPIC_API_KEY` satisfies that check. Both receive the gateway key.

```yaml
steps:
  - uses: anthropics/claude-code-action@v1
    env:
      ANTHROPIC_BASE_URL: https://llm-gateway.example.com
      ANTHROPIC_API_KEY: ${{ secrets.GATEWAY_API_KEY }}
      ANTHROPIC_AUTH_TOKEN: ${{ secrets.GATEWAY_API_KEY }}
```

**Variation.** Had the gateway expected its key in the `x-api-key` header, the workflow step would be one line shorter:

```yaml
steps:
  - uses: anthropics/claude-code-action@v1
    env:
      ANTHROPIC_BASE_URL: https://llm-gateway.example.com
      ANTHROPIC_API_KEY: ${{ secrets.GATEWAY_API_KEY }}
```